**When a Claude Code task goes sideways**

If an implementation in Claude Code starts going wrong, one option is to steer it with corrections while it is underway. Anthropic's Claude Code team advises against that and recommends making a new plan, starting as soon as the trouble appears. The way to do so is to switch back into plan mode, which is reached by pressing Shift+Tab to cycle modes.